One of your customers asks to keep its own safety data and handle the review of its own Safety Cases. If your Enterprise Frontier Safeguards (EFS) offering is non-promptable and runs on Claude Platform, that request triggers two steps. Confirm the customer is eligible, since this group has to be. Then create a user profile just for that customer, and do the same for any other in its position, because the offering's shared non-promptable profile excludes end customers who must be eligible.